Coding agents were being used programmatically, not just interactively, Cursor co-founder Michael Truell said in his Q&A with Anthropic. He gave four examples of what such agents do: they fix issues in an issue tracker automatically, address customer bugs as they come in, upgrade dependencies as they need to be upgraded, and patch security issues as they are found.